Confident but wrong output that cannot be told apart from a working connection is the danger of a connector that breaks without a sign. A missing connector is easier to deal with, because its absence leaves a gap anyone can see. On this reasoning, silent failure ranks below having no connector at all, a judgment stated in `credentials-and-failure-modes.md`, a reference file of the custom-connector skill in Anthropic's Claude for Manufacturing plugin.